**Adaptive thinking at `low` effort on Claude Sonnet 5.6**

Adaptive thinking at `low` effort is the replacement for running without thinking, because thinking can't be disabled on Claude Sonnet 5.6. Whatever model your Messages API code used before, move such requests to `low` and raise their output limit. The level is set in `output_config.effort`, as this request fragment shows:

```json
{
  "model": "claude-sonnet-5-6",
  "output_config": { "effort": "low" }
}
```

Thinking budgets return errors, so code from Claude Sonnet 4.6, Sonnet 4.5, Sonnet 4, or Haiku 4.5 must also replace its budgets with an effort level.